`Promise.all` is how TypeScript code runs the Claude Managed Agents session tool runner beside its own event loop. `runTools` iterates the runner, and `followSession` is the event loop that you write, which passes the `AbortController` signal to its requests. The runner is aborted once `followSession` returns, so `followSession` must reconnect until the turn is over.

```typescript
const runner = client.beta.sessions.events.toolRunner(session.id, { tools: [runTests], maxIdleMs: 0 });
async function runTools() {
  for await (const call of runner) if (call.isError) console.error(`${call.name} failed`);
}
const stop = new AbortController();
try {
  await Promise.all([runTools(), followSession(stop.signal).finally(() => runner.abort())]);
} finally {
  stop.abort();
}
```